A principal at a growth equity firm has two chores this week. He must find new targets that match the fund's preferences, and he must write up an active deal for the committee that votes on investments. His habit is to reuse last year's memo and search for targets by hand.

Two Skills in Anthropic's financial services plugins for Claude address these tasks. Skills are invoked during a session by typing "/" or clicking the "+" button:

```
/source [criteria]
/ic-memo [project name]
```

`/source` sources deals based on the criteria he supplies in place of `[criteria]`. `/ic-memo` drafts an investment committee memo for the project he names. These Skills are usable after the plugins are added from the Financial Services marketplace, with the financial analysis core plugin added first. Qualified professionals should review the AI-generated analysis before any decision rests on it.